**Q: What text does Claude actually read when I attach tab info to a click or typing result? The same output as `list_tabs`?**

It's similar, but not identical. For the Claude API's browser use tool (`browser_toolset_20260801`), the API turns your `browser_state` block (the list of open tabs) into a Tab Context footer below the result's text:

```text
Tab Context:
- Executed on tab_id: tab-1
- Available tabs:
  • tab_id tab-1: "Documentation" (https://example.com/docs)
  • tab_id tab-2: "Pricing" (https://example.com/pricing)
```

Each tab gets one line with its ID, quoted title and URL. A `list_tabs` result appends `(current)` to the active tab, and the footer's lines never carry that marker. The footer has an `Executed on` line that names the tab the call ran on. That value is the call's `tab_id` input if Claude passed one, and the active tab if it didn't.